**A weekly status digest from Claude Tag**

A weekly status digest is a scheduled post in which Claude Tag (Claude in Slack) summarizes where a channel's threads stand:

```text
@Claude every Friday at 3pm Pacific, post a digest of this channel: what closed this week, what's still open, and what hasn't moved in five days. Skip anything with a ✅ reaction.
```

The five-day threshold is concrete, so stalled work shows up without you asking for it. With this prompt, reacting ✅ to an item you consider done drops it from the digest.